`fetchUI` marks the deadline for attaching listeners in the Zoom Contact Center Android SDK: they should be added before it is called. This ordering comes from the Contact Center Android troubleshooting guide in the Zoom plugin, a partner-built Claude plugin, as the fix for SDK events not firing. The guide's stated cause is a listener that was attached after service launch or one that was removed early.